`wag` credentials may not survive a restore performed while rolling back self-hosted Claude Managed Agents. Such a credential lives in a vault and ties an MCP server URL to workload authorization grants (beta), under which the server gets an OAuth access token for the agent. When a restore removes one, calls to the MCP server don't necessarily stop. Sessions then call that MCP server with another credential, or with no credential at all.